**Annotated request: bearer token headers on `bedrock-mantle`**

Claude in Amazon Bedrock accepts Messages API requests at this path on the `bedrock-mantle` endpoint, with AWS handling authentication and billing:

```text
/anthropic/v1/messages
```

The `InvokeModel` and `Converse` APIs are not served there; they belong to `bedrock-runtime`.

A request can prove its identity either by being signed with AWS credentials or by carrying a bearer token. In AWS terminology the token is an *Amazon Bedrock API key*. AWS advises signing with temporary credentials wherever that is possible, which puts the token behind the other two authentication paths (Bedrock service roles and IAM assumed roles). Its place is in software that has no way to sign.

For a direct HTTP request, the token goes in a header. Either form works:

```text
x-api-key: <token>
```

```text
Authorization: Bearer <token>
```

The token takes the place of the signature, so the parts that exist for signing come out of the request. Examples of what to omit:

| Omit | What it is |
| --- | --- |
| `x-amz-security-token` | A request header |
| `--aws-sigv4` | A cURL option |
| `-u` | A cURL option |

Those three are examples, and the rule covers request-signing parts in general.

Code that uses Anthropic's client SDK delivers the token by another route, an environment variable:

```bash
export AWS_BEARER_TOKEN_BEDROCK="<token>"
```